# Troubleshooting: when /math-proof:siege stops before it begins

The siege skill of the math-proof plugin for Claude Code is called as `/math-proof:siege [NAME=value …] <problem statement, or the path of a file holding it>`. Several conditions make it halt with a short message instead of starting work on the problem.

**No file exists at the path you gave.** Your argument could only be a file path, meaning a single line ending in .md, .txt or .tex, or a single token without spaces that contains "/" or "\", and nothing was there. The message gives the absolute path that was checked. Correct the path, or give the problem in full as text after the command.

**No problem was given.** With neither a readable problem file nor any problem text, the skill shows the usage line and reminds you that a stopped run is resumed by repeating its original line in the same directory.

**The plugin's files are not where expected.** Ahead of Setup, the skill runs its bookkeeping script, ledger.py, without arguments and looks for output beginning "usage:". When Python cannot open the script, the path is resolved again through the skill's fallback locations. If no ledger.py turns up, reinstall math-proof from `/plugin`.

**The bookkeeping script could not be run.** Both `python3` and the retry with `python` failed. On Windows, a reply that Python "was not found" and can be installed from the Store is one trigger for the retry. The message quotes the command and the shell's reply. Make Python 3.7 or later available on the PATH under either name, then give the same line again.